# The reach of a marketplace dry run

A plugin marketplace kept in Git reaches a Claude Enterprise organization through synchronization, which reads the repository's content. The Plugins API lets an administrator preview that process. `POST /v1/organizations/plugin_marketplaces/validate_repository` fetches a public GitHub repository, and `POST /v1/organizations/plugin_marketplaces/validate_archive` inspects an uploaded `.zip` of the marketplace directory. Both only report: no connection is made, no content is kept, and the Activity Feed gains no entry.

How much the preview can see depends on where the content lives. The repository endpoint takes a JSON body with a required `repository_url`, an `https://` address on github.com, and an optional `ref`:

```json
{
  "repository_url": "https://github.com/example-org/claude-plugins",
  "ref": "release-candidate"
}
```

A `ref` is a branch name or a full 40-character commit SHA. Without one, or with `null`, validation uses the branch a synchronization would read, which is usually the default branch. The report repeats a named branch in its own `ref` field and gives `null` for a SHA, an archive, or an unnamed default branch.

The fetch is anonymous, so a private repository looks absent and is reported as not found. The report code `marketplace_repo_sign_in_required` can also appear when GitHub wants a sign-in. Private repositories and repositories on other hosts therefore go through the archive endpoint.

An archive extends the preview to the files inside it and no further. A plugin may draw on a source outside the repository, and the two endpoints treat such sources alike. When the source is on GitHub, it is read anonymously, and a private one comes back as not found. When it is on any other host, it is not fetched. The plugin then normally carries the warning `marketplace_validate_source_not_checked`, and the check is deferred until the marketplace actually synchronizes.